According to the `documentation` skill in Anthropic's Engineering plugin, an onboarding guide has four topics to cover. Environment setup is listed first, then key systems and how they connect. The guide should also present common tasks with walkthroughs and explain who to ask for what.